**Since the feed never stores the agent proxy key, how do I identify a specific one later if I need to revoke it?**

Use the `jti` field. When an administrator mints an agent proxy key for a self-hosted Claude Code runner pool (the key a customer-run agent proxy trades for short-lived proxy tokens), the Compliance API feed records a `claude_code_runner_pool_proxy_key_minted` activity. Its `jti` is the minted key's unique identifier, the key's JWT `jti` claim, and it can be used to revoke that key later. The same activity gives `runner_pool_id`, the pool the key was minted for (for example "ccpool_01HX..."), and an optional `expires_at`, a date-time saying when the key expires.